A mistyped domain and a forgotten restart produce the same proxy log line in a Claude Platform MCP tunnel (research preview). One procedure covers both causes: copy the exact domain from the tunnel detail page into `tunnel_domain`, then run `docker compose restart mcp-proxy` so that the proxy picks up the edited `config.yaml`. The log line that calls for this procedure is `no route for host`.